**Where do I look up my fast mode limits for the Claude API, and can my code watch how much of them I'm using?**

There is a place for each. To see the limits themselves, open the Rate limits page in the Claude Console at `platform.claude.com/spending/rate-limits`. To follow your usage against those limits from code, read the `anthropic-fast-*` response headers, meaning the headers whose names start with `anthropic-fast-`.

Fast mode covers requests sent with `speed: "fast"`, and its rate limits are separate from the standard ones, which is why it's worth monitoring separately. Watching the `anthropic-fast-*` headers lets your client slow down before it exceeds a fast mode limit and receives a 429 error with a `retry-after` header.